Your stop script will find `ANTHROPIC_WORK_ID` unset unless you fill it in, because the script runs in operations tooling and not on a self-hosted Claude Managed Agents (beta) worker host. Look up the target work item's ID first, then set the variable. The organization API key that you use for the stop call is rejected by the lookup, which is the List Work Items endpoint. Send the environment key to that endpoint instead, as `Authorization: Bearer $ANTHROPIC_ENVIRONMENT_KEY`.